Claude Platform on AWS does not inherit anything in three categories from an existing first-party Anthropic organization: API keys, workspaces, and Claude Console settings. None of them carry over to the new organization that sign-up creates. When you move, create your workspaces in the new organization and switch your applications to Claude Platform on AWS authentication.